**Q: Sumeet Doshi's Code with Claude talk: what was it supposed to cover?**

The session description for Sumeet Doshi of HaemoLink at Anthropic's Code with Claude event opened by stating the problem: "Every minute a doctor can't find blood a life is at risk." It then said Doshi would share how he went from seeing that crisis to shipping HaemoLink, his mobile app. The planned subject was his path from witnessing doctors unable to find blood to putting out a working product. According to the same description, he built the app entirely on his own with Claude as his build partner, and it was in active pilot with doctors at the time.